Missing facts, grader errors, infrastructure breakage, poorly organized content and run-to-run noise are five different reasons that a Claude-powered app keeps failing eval cases after tuning has stalled. Telling them apart takes reading each failing train-split transcript far enough to see the cause, and every remaining failure gets this reading. In the `/claude-api hillclimb` workflow a newly spawned, isolated analyzer subagent does the work and files each case under artifact gap, grader disagreement, harness / infra, structural or variance.